Keeping the sign-in and the code in the same environment is the point to remember when using the Claude Platform command-line tool on a Windows computer. Code locates a CLI sign-in made in the Linux environment when it runs there too. That environment is Windows Subsystem for Linux, or WSL, where Windows users can install the `ant` CLI with the same curl command used on macOS and Linux:

```bash
curl -fsSL https://platform.claude.com/install/ant.sh | sh
```